**We flip citations and web search on or off depending on the user's question, and sometimes adjust `speed`. What does that cost us in Claude API prompt caching?**

Each of those changes throws away two of the three cache tiers. The Claude API caches tools, system and messages as separate layers, in that order. Changing `speed`, toggling web search, or toggling citations leaves the tools cache valid, but the system cache and the messages cache are both invalidated. Editing the content of the system prompt has the same effect: tools survive, while system and messages do not. So a request that flips one of these settings can still read your cached tool definitions, but not the cached system prompt or conversation.